Someone who complains during setup of Anthropic's ip-legal plugin that renewals sneak up on them is offered the portfolio tracker, with a pull of everything due in the next 90 days. Slow enforcement prompts an offer of the cease-and-desist skill, and messy open source prompts the OSS compliance skill. Alongside these suggestions, Claude gives a summary of the newly written profile, invites corrections, and offers to run a proposed mark through clearance as a test. These post-profile instructions are in the cold-start-interview skill of the claude-for-legal repository.